**When `/ship` fixes conflicts but doesn't reply or re-run**

In some Claude Code sessions, Claude pushes fixes and resolves conflicts on a pull request yet can't reply, resolve a thread, trigger a re-run, use CI logs, handle optional Azure DevOps checks, or take on an added reviewer or bot. These are sessions in which `/ship`, the command that normally opens the pull request, doesn't provide its commit and push. The order of work changes there: create the pull request on your own first, and enter `/ship` afterward. Claude Code's name for the resulting follow-up is a limited watch.